**Q: If my HubSpot batch call returns, every record in it went through, correct?**

No. In HubSpot's CRM batch endpoints, success or failure is decided per input, so one call can contain both outcomes. The hubspot-api skill's endpoint reference in Anthropic's claude-tag-plugins repository says to read `status` and `errors` in the response. The batch endpoints are all POSTs under `/crm/v3/objects/{type}/batch/`, and there are five: `read`, `create`, `update`, `upsert` and `archive`. Each accepts at most 100 inputs, so a job of 250 records takes three calls, and the response of each one has to be checked.